Writing an alert rule for a furniture-assembly helper on Claude Opus 5.5, a developer needs exact field values to match whenever outdated reasoning slips through to the model without an error.

Those cases appear in the `input_transformations` array, which the Claude API adds to responses when the beta header `thinking-binding-controls-2026-08-01` is sent. With `prefix_mismatch_behavior` unset, a thinking block can fail the prefix check (its preceding `system`, `tools`, or messages changed) and still reach Claude Opus 5.5. Its record has this shape:

```json
{
  "type": "thinking_mismatch_allowed",
  "path": "messages.1.content.0",
  "reason": "prefix_binding_mismatch"
}
```

The rule should match on `type` and `reason`, since `path` depends on which block the entry names. Entries are per block, not per request, so a response with three of them means that three thinking blocks failed and got through.